**Two authentication modes for billing a linked customer, compared**

Apps built on Linked billing, within the Claude Platform OAuth Beta Service, run in one of two modes. A single setting, named `disable_operator_only_auth` in the API, selects between them. In the default mode, called operator-only authentication, the operator service account needs no customer token: it names the customer's user profile and sets `bill_to: "user_profile"` in `billing_policy`. In the other mode, only the customer's own OAuth access token can bill that customer.

| Situation | Setting off (default) | Setting on |
| --- | --- | --- |
| The service account alone sets `bill_to: "user_profile"` for a linked customer | The customer is billed | `403 user_profile_not_billable` |
| A bug names the wrong user profile | The wrong customer can be billed | The wrong customer can't be billed |
| A customer's access token expires | The service account can still bill them | Billing depends on a refresh |

The stricter mode suits an app only after every customer's requests use their own access token. Losing a customer's refresh token then blocks billing for them until they link again. Anything that halts refreshes, such as switching off **Offline access** or clearing the default workspace, causes all customers' requests to fail as their tokens expire.

To switch, open the app's **Client authentication** tab in the Claude Console, turn on **Disable operator-only tokenless authentication** under the operator service account, and confirm in the dialog box. Turning it off again restores the default.

While the setting is on, the service account still manages user profiles and sends the requests that you pay for. A customer whose requests get the `403` keeps showing as **Linked**, so your logs are the place to watch for the error.